`references/hooks-patterns.md` is a reference file inside the claude-automation-recommender skill, which ships in the claude-code-setup plugin in the GitHub repository anthropics/claude-plugins-official. The file maps things that can be detected in a codebase, such as a formatter's config file or a lock file, to the Claude Code hook worth recommending. It describes its entries as common patterns. For tools or frameworks that it does not list, it tells Claude to use web search to find suitable hooks.